**Q: Which timestamps can I read from a Bedrock memory store in the Anthropic Terraform provider, and does archiving count as an update?**

The `anthropic_beta_bedrock_memory_store` resource exposes three read-only timestamps, each a string. `created_at` tells you when the memory store was created. `archived_at` tells you when it was archived, and it is null if the store hasn't been archived. `updated_at` tells you when the store was last changed.

Archiving does set `updated_at`, but only the first time the store is archived. If what you want to know is whether a store has been archived at all, check whether `archived_at` is null.